A general counsel's company sold shares to the public, and buyers now say the offering paperwork left out something important. He wants to know what they must show. The claim-chart skill's element templates in Anthropic's claude-for-legal repository give three baseline elements for a §11 Securities Act claim. The plaintiff acquired a security issued pursuant to a registration statement. That registration statement contained a material misrepresentation or omission. Finally, there is tracing, meaning the plaintiff's shares are traceable to the allegedly defective registration statement.

The template's caveat matters for his defendants: liability is strict for the issuer, underwriters and directors have due diligence defenses, and damages are statutorily defined. He can therefore look at the company's position separately from the directors'. The list is a baseline, so he confirms it against the governing statute or pattern jury instruction before mapping evidence.